`${CLAUDE_PLUGIN_ROOT}` is the variable that Anthropic's create-cowork-plugin skill prescribes for every path that points from one part of a plugin to another. The skill belongs to the cowork-plugin-management plugin in the knowledge-work-plugins repository. It tells Claude to use the variable in hooks and in MCP configs, which covers hook script paths in `hooks/hooks.json` and local MCP server paths in `.mcp.json`. Absolute paths are never to be hardcoded.